`next_page` is the response field that signals when pagination has finished on the Claude Compliance API's beta endpoint `GET /v1/compliance/organizations/{org_uuid}/user_preferences`. Clients follow it until it is `null`. The number of rows is not a reliable stop signal: the server bounds the work it does per request, so a page may hold fewer rows than the `limit` query parameter allows, or no rows at all, and still not be the last page.